A cardiologist planning a blood pressure study expects a 5 mmHg difference between groups with a standard deviation of 15 mmHg. He wants to know how those figures become a participant count.

His primary endpoint is continuous, meaning a mean change or score change. For such an endpoint in a superiority trial, the clinical-trial-protocol skill from Anthropic's life-sciences repository runs its calculator script with `--type continuous`. The `--effect-size` (mean difference between groups) and `--std-dev` values are provided by the user. With his numbers and the default optional settings, the command is:

```bash
python scripts/sample_size_calculator.py \
  --type continuous \
  --effect-size 5 \
  --std-dev 15 \
  --alpha 0.05 \
  --power 0.80 \
  --dropout 0.15 \
  --design superiority \
  --output waypoints/02_sample_size_calculation.json
```

The `--alpha`, `--power` and `--dropout` flags take his own values if he customizes them. The result is saved to `waypoints/02_sample_size_calculation.json`.